# Separating Staging From Production With Claude Platform Workspaces

A common reason to create workspaces is to keep environments apart. A team makes one workspace for staging and another for production, then gives each its own members, service accounts, Developer API keys, and resource limits. Both remain in a single Claude Platform organization, which keeps billing and administration in one place. Each receives an identifier with the `wrkspc_` prefix, for example `wrkspc_01JwQvzr7rXLA5AGx3HKfFUJ`.

The next decision is key scope. A Developer API key is scoped either to one workspace or to the organization. The staging service suits a workspace-scoped key, because such a key can access only resources inside that workspace and can't touch production's. A deployment tool that works in both environments could use an organization-scoped key, in which case every Claude API request must include a workspace ID header that selects the workspace.

Older services may still use keys scoped to the default workspace, which exists in every organization. Such a key's `scope` field contains the default workspace's `wrkspc_` ID, and API responses carry the same ID in the `anthropic-workspace-id` response header. To confirm the match, pass the ID to Get Workspace (Update Workspace accepts it as well), or call List Workspaces with `include_default=true`. A list call without that parameter skips the default workspace.

Teams that extend the pattern, such as one workspace for each preview environment, should watch the total. An organization may have 1,000 workspaces by default, not counting the default workspace or archived ones. A creation request at the limit fails with a `400` error and the message `Workspace limit reached`, and raising the ceiling means contacting the account team.